Adequate data volume is the reason community development financial institutions (CDFIs) across the country were invited to contribute de-identified historical lending data to one shared pool. The plan, as Chief Data Officer Sachi Shenoy stated it to Anthropic, is to train a much larger predictive financial model on all the contributed data sets combined. This pool is the data commons, launched in June 2026 by Pacific Community Ventures.